# Code Review: A Sign-Out Script for Claude Enterprise

The submitted script calls the Claude Admin API's Sign Out User endpoint, in beta for Claude Enterprise organizations, to sign a member out of Claude everywhere:

```bash
curl -s -o /dev/null -X POST \
    https://api.anthropic.com/v1/organizations/users/$USER_ID/sign_out \
    -H 'anthropic-version: 2026-10-21' \
    -H "Authorization: Bearer $ANTHROPIC_API_KEY"
```

**Blocking: wrong header kept.** The script sends the optional `anthropic-version` and omits the required `anthropic-beta`, so every run fails with `400`. The request has no body and should read:

```bash
curl https://api.anthropic.com/v1/organizations/users/$USER_ID/sign_out \
    -X POST \
    -H 'Content-Length: 0' \
    -H 'anthropic-version: 2026-10-21' \
    -H 'anthropic-beta: admin-user-sign-out-2026-10-08' \
    -H "Authorization: Bearer $ANTHROPIC_API_KEY"
```

**Blocking: the body is thrown away.** Refusals are `400` or `403` errors that explain themselves, and the code to branch on sits in `error.details.error_code`. Log the message too. With `cannot_sign_out_managed_member` (`403`), returned when the member has the `managed` role and this key or token cannot sign them out, the message says which keys and tokens can. Add a default branch for `sandbox_egress_restricted` (`403`) and the general HTTP errors.

**Blocking: no handling for `503`.** That status means the request should be sent again to finish the sign-out. Whatever the first attempt ended stays ended, so the repeat loses nothing.

**Suggestion: print the success object.** A `200` carries a `BetaOrganizationUser`, with fields such as `id`, `added_at`, `email`, `name`, `role` and `type` (`"user"`). Showing `email` lets the operator confirm that the intended person was signed out.